**Categorical approval in MCP code mode**

Categorical approval is an option for Model Context Protocol (MCP) hosts that implement programmatic tool calling (code mode), in which model-written code calls MCP tools from a sandbox. Instead of prompting the user on each iteration, the host may issue a grant such as "allow `ticketing_createIssue` for this script run", where `ticketing_createIssue` is an example function that files a ticket. The grant does not remove checking: the broker, meaning the host component that relays sandbox calls to servers, must still evaluate every call against it.